**`context.signal` in a tool's `run` method (Anthropic TypeScript SDK)**

The `context` argument, the second parameter of a tool's `run` method, is a `BetaToolRunContext` that carries the abort signal given to the beta tool runner. It has two uses. Calling `context?.signal?.throwIfAborted()` at the top of `run` throws an `AbortError` when cancellation happened before `run()` was called. Handing `context?.signal` to a downstream operation such as `fetch` lets that operation be cancelled while it is in flight. The `url` below is whatever address the tool fetches.

```ts
betaZodTool({
  name: 'long_task',
  inputSchema: z.object({ query: z.string() }),
  description: 'A long-running task',
  run: async (input, context) => {
    context?.signal?.throwIfAborted();
    const result = await fetch(url, { signal: context?.signal });
    return result.text();
  },
});
```